"Fraud Review Agent with MongoDB Atlas and Claude Managed Agents" is a Claude Cookbook recipe, published June 22, 2026, that connects a MongoDB Atlas cluster to an agent running on Claude Managed Agents, Anthropic's hosted agent loop and sandbox. Atlas takes three roles for the agent: retrieval engine, graph store and system of record. The recipe is built only from standard Managed Agents patterns, namely custom tools and MCP toolsets, so it requires no platform-level MongoDB integration.